If one speaker misses what Claude just said aloud while it translates a face-to-face conversation, the translation can be played again: a touch and hold on it, followed by a tap on "Read aloud," repeats it. Muting takes a single tap on the microphone button. Both controls are available during live translation, the shared-phone beta that Claude for Android and Claude for iOS (iPhone only) provide on the Pro, Max, and Ultra plans.